The operations lead at a furniture retailer keeps order history in a cloud warehouse, while the sales team logs its deals in a separate customer system. He wants charts without first copying everything into spreadsheets. Claude Dashboards, which Anthropic announced in beta on October 8, 2026, is built for data that lives in such places. It connects to a data platform such as Amazon Redshift, BigQuery, ClickHouse, Databricks, or Snowflake, and it also works with a user's other connectors, such as Salesforce. His orders are in Snowflake and the deals are in Salesforce, so both systems are among the examples Anthropic named. He connects Claude Dashboards to Snowflake, keeps Salesforce as one of his other connectors, and asks his question in plain language. The beta was offered on paid plans.